A workflow run, one execution of an agent-written program that runs many agents, begins in Claude Managed Agents (beta) without waiting for anyone's consent. The agent writes the workflow and starts the run in a single turn, and the platform has no approval step between the two. A review of the plan has to be requested: tell the agent to describe the run and wait for your approval. Should a run start that you never approved, ask the agent to stop it.